**Q: One of our plugins ships a remote MCP server, but I'd like to configure that connection centrally as the admin, not rely on the plugin's own definition. Can Claude Desktop on 3P do that?**

Yes, through `managedMcpServers`, the setting for MCP servers that an administrator defines. If one of your entries has the same `url` or the same name as a plugin's remote server, Claude Desktop on 3P (third-party) uses your entry in place of the plugin's. Give the replacement entry three things:

- a `transport`
- the plugin server's `url`
- either `oauth` or `headersHelper`

Choose `oauth` when users should sign in themselves, and `headersHelper` when the server takes its token from a script.